**Usage records for a self-hosted Agent Proxy**

A usage record is something Anthropic can keep, apart from network events, when a request through a self-hosted Agent Proxy uses a credential saved in the organization's settings, even one holding only a secret reference. It contains identifiers, such as the session's, the credential's, the member's account ID, and the Slack team, channel, and thread IDs, plus the credential's service type, Anthropic's decision, and a keyed hash of the host. Path, headers, and body are absent. Usage records from Claude Tag work ignore the data retention period and have no set expiry.